Direct messages (DMs) and private channels remain private when Claude joins a channel in a team workspace such as Slack. Other public channels are treated differently: an organization can let Claude draw on their information and data. This line between public and private content applies to Claude Tag, the product for Team and Enterprise accounts.